A museum's web coordinator is testing a click-through prototype of an exhibit site and can't find the button he used to press before trying the navigation. After a project moves from standalone Claude Design (claude.ai/design) to Claude, there is no Play mode. He clicks links right on the page.

If clicks seem to do nothing, he checks whether Properties or comments are open, because links pause while either one is showing. Two kinds of links don't open in a moved project: links to files that aren't pages, like Excel or PDF, and some links that jump to a spot on the same page. That explains why the link to the exhibit's PDF floor map fails. The project's other files can be found under All project files in the Pages menu.